**Empty files in an MCP upload from Claude**

An empty file is one whose `size` is 0 in the arguments Claude sends on the first call of an upload. Under the experimental File Uploads and Downloads extension (`io.modelcontextprotocol/files`), a remote MCP server returns no upload target for it. When the tool's schema requires `digest`, the SHA-256 of the bytes, and the value doesn't match, the server returns a result with `isError: true`. When none of the files in the call needs a target, the server runs the tool and returns its result.